`APIKeyCreatedBy` is an object in the Claude API's organization API key reference that identifies the actor that created the object. It has two fields:

```
type: "service_account" or "user"
id: string
```

The `type` field gives the kind of actor, either a service account or a user. The `id` field holds that actor's ID as a string.